Users wanted to stay in Notion and say, "Claude, help me make this website," without going through one agent to reach another. Product manager Eric Liu gave Anthropic that demand as a reason for an integration decision. He also pointed to a gap: Notion's agent handles Notion well but is not the best at coding, while in his view Claude models are very good at it. The solution Notion chose was Claude Managed Agents, whose API, Liu said, the team simply pulled in and found working within the product.